The receiver for a veterinary-clinic scheduling app listens on a bare IP address at port 8443, and its developer plans to register that address twice, once for key alerts and once for bucket alerts. The plan breaks three rules.

An organization webhook endpoint (beta on the Claude API, header value `webhooks-2026-10-07`) is a URL where Anthropic sends events about an organization. Its `url` field must be HTTPS on port 443, and it must use a public domain name, not an IP address. Two enabled organization webhook endpoints in one organization also can't share a URL.

The fix is a public hostname served over HTTPS on 443, and either two distinct URLs or one endpoint that lists both groups of events:

```json
{
  "url": "https://example.com/anthropic-webhooks",
  "enabled_events": ["external_key.failed", "external_storage.failed"]
}
```